Claude for Financial Services appears in Anthropic's Enterprise AI Transformation Guide as an example of agentic tooling for finance functions. The guide says that finance functions use tooling like it to streamline analysis, automate reporting and improve forecasting accuracy. Finance is one of the functional areas that the guide suggests companies consider when choosing AI pilot projects.